A developer who types `claude` in a terminal gets a Claude Code session that the corporate launcher variable never touches. Wrapping such sessions takes a separate step: an extra script called `claude`, placed ahead of the real command on `PATH`, which hands the real binary to the launcher. The installer-managed symlink must stay as it is. Double wrapping of the background service or the sessions it hosts isn't a concern, since they skip `PATH` entirely and are reached only by `CLAUDE_CODE_PROCESS_WRAPPER` (v2.1.208 or later, not Windows) or its `processWrapper` equivalent (v2.1.210 or later).